**Do I have to wait for a Claude Cowork task to finish before doing something else?**

*My market sizing is still running, and I thought Cowork could only handle one thing at a time, so I've been sitting here watching it. How would I even know if it needs me?*

There's no need to watch it. Cowork, a workspace in Claude, handles the full research and formatting loop, and while the task runs you can open a new session from the sidebar for other work. The signal to look for is a grey dot in the sidebar, which appears when the running task needs your attention. When you see the dot, go back to that session.